**A festival plan that crosses three specialties**

Planning one stage at a music festival means scheduling changeovers between bands, checking each act's equipment list against inventory, and producing a budget spreadsheet. A developer's assistant on `claude-opus-5-6` gives broad event advice but follows none of the organizer's actual methods.

Agent Skills address both the generality and the breadth. A Skill packages instructions, metadata and optional resources, tailoring Claude's capabilities to a domain-specific task and turning a general-purpose agent into a specialist. Skills also compose: several can be combined for complex, multistep tasks.

The developer can write one custom Skill for changeover scheduling and another for equipment checks, then add Anthropic's pre-built Excel Skill for the budget. On the Messages API, each of the three is listed by `type` and `skill_id` in `container.skills`, and the request includes the code execution tool.